`claude auth login` is Claude Code's login command. Since version 2.1.126, it accepts the OAuth code pasted directly into the terminal when the browser callback can't reach localhost. The Claude Code changelog names three environments where this situation arises: WSL2, SSH and containers.

```bash
claude auth login
```